`GET /v1/organizations/analytics/cost` reports an organization's Claude cost in USD. Its counterpart, `GET /v1/organizations/analytics/usage`, reports token counts and request counts. Together these two endpoints make up the Usage and Cost Analytics API, which is in beta on Claude Platform.

```text
GET /v1/organizations/analytics/usage
GET /v1/organizations/analytics/cost
```

Neither path changes with the organization type. Claude Console organizations and Claude Enterprise organizations use identical endpoints, parameters and response fields.